`capabilities.context_management`, `capabilities.compaction` and `capabilities.server_tools` each contain named sub-entries in the example response of the Claude API's beta Get a Model endpoint, `GET /v1/models/{model_id}`. The first lists `clear_thinking_20251015`, `clear_tool_uses_20250919` and `compact_20260112`. The second lists `summarize`. The third lists `code_execution` and `web_search`. Every sub-entry has a `supported` flag, as the compaction object shows:

```json
"compaction": {
  "summarize": {
    "supported": true
  },
  "supported": true
}
```